# Code review: refreshing a plugin list with the TypeScript Agent SDK

The submitted code reloads plugins on a running query `q`, the Query object that `query()` returned:

```typescript
const result = await q.reloadPlugins();
const agents = await q.supportedAgents();
for (const p of result.plugins) {
  console.log(p.name, p.version);
}
```

**The subagent list is stale.** `supportedAgents()` keeps returning the list captured at initialization, so it won't reflect the reload. The current set is in `result.agents`, in the same shape.

**The response already has the refreshed state.** `reloadPlugins()` returns an `SDKControlReloadPluginsResponse` that describes the session after the call. `commands` matches the shape from `supportedCommands()`, and `mcpServers` matches the shape from `mcpServerStatus()`. The code also skips `error_count`, the number of errors from loading plugins, which is worth surfacing.

**`version` needs care.** Each `plugins` entry gives the plugin's `name` and install `path`. `version` repeats whatever the plugin's manifest declares and is left out when the manifest declares none. The plugin author controls the value, so validate it before trusting it.

```typescript
const result = await q.reloadPlugins();
console.log(result.agents, result.error_count);
for (const p of result.plugins) {
  console.log(p.name, p.path);
}
```

**Attributing agents to plugins.** If the screen should also show which plugin an agent or skill comes from, `getContextUsage()` provides `pluginId` on `agents` and `skills.skillFrontmatter` entries (Agent SDK v0.3.304 or later). The ID takes the form `name@marketplace`. For a plugin that didn't come from a marketplace, the part after `@` names its origin, such as `inline` for one loaded through the `plugins` option. Entries that don't come from a plugin have no `pluginId`.